# Design note: when mods load and what they may do in Claude Code

A mod is an extension loaded into Claude Code, and Claude can write one during a session. Mods can make tool calls of their own through `$.tool.call` and `$.mcp.call`. Claude Code 2.1.321 (November 9, 2026) revised several rules around them.

**Activation followed the permission mode.** In auto and bypass modes, mods that Claude writes were changed to turn on without asking. Two managed (organization-set) settings do not alter this: the mods turn on even with `allowUnsandboxedCommands: false` or `allowManagedDomainsOnly` in force. In `dontAsk` mode, mods that Claude writes do not load.

**Prompts were removed, prohibitions kept.** A mod's own `$.tool.call` or `$.mcp.call` was changed to raise no permission prompt. That holds under the user's own ask rules, and it holds in `dontAsk` and `-p` runs. Deny rules and organization policy continue to apply to these calls. An ask rule is therefore the wrong instrument for restraining a mod; a deny rule is the one that takes effect.

**Edits became live in headless sessions.** Sessions running headless, without an interactive terminal, began reloading mods in `.claude/skills` whenever their files change. `CLAUDE_CODE_PLUGIN_DIR_WATCH=0` disables the reload.

**One location stopped loading.** Nested skill loading, where a `.claude/skills` folder loads when Claude works on files in that part of the tree, gained an exception. Any `.claude/skills` folder inside `~/.claude/plugins` no longer loads when Claude works on files there.